**Using `claude doctor` when an MCP error asks to unlock the Mac keychain**

`claude doctor` tells you whether unlocking helps when Claude Code's `Couldn't read the stored credentials for MCP server` error mentions your Mac's keychain. Run it in the shell session you use for Claude Code and look for a keychain warning. If a `macOS Keychain is not writable` warning suggests `security unlock-keychain`, or the shell has no `claude` command, run this in that session:

```bash
security unlock-keychain ~/Library/Keychains/login.keychain-db
```

Skip the command when no keychain warning is listed. If the warning says `Unlocking the Keychain won't help`, skip it and follow the fix in the warning.